**Computer Use Demo: how do I edit the code from my own machine while it runs in Docker?**

Mount the local Python module into the container. The development `docker run` command for the Anthropic Computer Use Demo (`computer-use-demo` in the anthropics/claude-quickstarts repository) includes this volume option:

```bash
-v $(pwd)/computer_use_demo:/home/computeruse/computer_use_demo/
```

The path before the colon is the `computer_use_demo` directory under your current working directory on the host, meaning the machine that runs Docker. The path after the colon, `/home/computeruse/computer_use_demo/`, is where that directory appears inside the container. With the module mounted this way, you can edit the files from the host instead of working inside the container.